`builtinToolPolicy` sets approval for built-in tools in Claude Desktop on third-party (3P) deployments, and its value `ask` requires user approval for each matching call. Setting `ask` on `Write` and `Edit` alone leaves a gap: Claude's shell commands can still change files without a prompt. Set `Bash` to `ask` as well. Scheduled tasks are also affected, since a scheduled task in the Claude tab skips unapproved calls after two hours.

```json
{
  "builtinToolPolicy": {
    "Write": "ask",
    "Edit": "ask",
    "Bash": "ask"
  }
}
```